A string such as `memstore_01Wf3kQ8tZxB2mVr7HcJ4aNd` points to exactly one Managed Agents memory store on Amazon Bedrock (Claude API beta). Strings of this kind match the regular expression `^memstore_(local_)?[0-9A-Za-z]{24}$`: the `memstore_` prefix, an optional `local_` part, then 24 alphanumeric characters. Store names can repeat, while this value is unique. It is returned as the store's `id`.